**Reducing the configuration stored on users' computers**

An administrator who wants Claude Desktop devices to store less of the Enterprise Admin Console configuration can cut the local copy down to two things: the organization ID and restrictions. This works for Claude Desktop 2.7032.0 and later; older releases disregard the setting and retain the entire configuration apart from secrets. The path is **Organization settings**, then **Desktop 3P**, then **Telemetry & updates**, where the switch to turn on is **Keep only your organization ID and restrictions on disk**.